**The minimum for a column layout in Notion**

At least 2 columns, each containing at least 1 child block, are required when a column layout is created through the Notion API. A request with a single column, or with an empty one, does not meet that rule. Content blocks sit inside the individual `column` blocks, and the columns in turn are the children of an outer block. According to Anthropic's notion-api skill in the claude-tag-plugins repository, that outer block is `column_list`.